A member of a valuation committee has an hour before a meeting and wants to know which holdings changed in value this period, by how much, on what grounds, and which changes matter most to the fund.

The Chronograph GP plugin in the Claude marketplace answers this with `chronograph-markup-markdown-brief`. A markup is an increase in a holding's valuation and a markdown is a decrease. Using Chronograph investment metrics, the component identifies which portfolio companies were marked up or down in the period and quantifies each change. It surfaces the stated basis for each one, meaning the grounds given for the new mark. Finally, it ranks the changes by impact on fund NAV (net asset value). That ranking lets the committee member start with the moves that shifted the fund's value most.